**Q: I'm preparing an SSH server for the Claude Desktop older-servers change, and this check returns `no matching host key type found`. Do I have to throw out the existing host keys?**

```bash
ssh -o "KexAlgorithms=-diffie-hellman-*,mlkem*,sntrup*" -o "HostKeyAlgorithms=-ssh-dss*,ssh-rsa*" -p 22 git.example.com
```

No, keep them. Add a 384-bit ECDSA host key alongside the server's current keys, and update any client that pins the server's fingerprint. Check the server's `HostKeyAlgorithms` setting as well: if it doesn't allow ECDSA, add the new key's type to it, such as `ecdsa-sha2-nistp384`. Run the check again after each change. These steps apply to SSH and SFTP servers used in chats and tasks with Claude for Government and Claude Desktop on third-party (3P).